**Claude can't send email or edit my calendar from my Outlook.com account**

If you connected a personal Microsoft account (Outlook.com, Hotmail, Live, or MSN) to Claude on a Free, Pro, Max, or Ultra plan and see no tools for sending email, changing calendar events, or updating OneDrive files, those write tools may have been switched off. A personal account needs no admin setup, so the fix is in your own settings: click "Microsoft 365" and verify that the write tools for the Microsoft 365 connector are on under Tool permissions.